When Figma frames need to become code that uses a project's design system, the Figma plugin for Claude Code supplies a dedicated command for the job. The frames are what gets translated, and the project's design system is what the translation draws on. The command to use is the following one:

```
/implement-design
```